A few answers credited to Claude Fable 5.1 configurations in August 2026 were produced by a different model after a safety stop. In solo runs, a safety refusal led to a substitute answer on two charts per run. In advisor runs, where Fable 5.1 was consulted by another model, a production safety filter stopped its reply 4 times out of 219. The substitute in both cases was Claude Opus 5. Anthropic recorded this on Surge AI's Chartography benchmark, on Claude Managed Agents under the platform's launch serving settings.